**Decision guide: three ways to give a Claude Managed Agent access to MongoDB**

Claude Managed Agents (CMA) runs the agent loop on Anthropic's side, and you drive it through the beta surface of the Anthropic SDK (`client.beta.agents`, `client.beta.sessions` in Python). The Claude Cookbook recipe "Fraud Review Agent with MongoDB Atlas and Claude Managed Agents", published June 22, 2026, offers three ways to wire in a database.

| Path | Where queries run | What the agent gets | Cost or condition |
|---|---|---|---|
| A: host-side custom tool | Your backend, with pymongo | A fixed query set | Safest default; secret stays in your backend |
| B: in-sandbox pymongo | Inside the sandbox | Direct database access | Self-hosted sandboxes only |
| C: self-hosted MongoDB MCP server | A server that you host | The broadest query surface | You run a server |

**Can you list the queries ahead of time?** Choose Path A. Your application defines a custom tool, runs each call itself and keeps the credential.

**Do you run the sandbox on your own infrastructure?** Path B becomes possible. The MongoDB client lives in the sandbox, `MONGO_URI` is an ordinary container environment variable, and the agent queries MongoDB straight from its bash tool. Avoid this path on a cloud sandbox, where the connection string would land in session history.

**Does the agent need to compose its own queries?** Consider Path C. Host the official MongoDB MCP (Model Context Protocol) server behind HTTPS and register it as an `mcp_toolset`, using the standard CMA MCP and vault wiring. The agent can then use `find`, `aggregate` and `$vectorSearch` instead of a preset list.

If none of these questions settles it, the recipe's advice is to stay on Path A, which is also the path that its fraud-review agent uses throughout.